Structured outputs and system prompt instructions are the two alternatives to prefilling on Claude 4.6 and later models and on Claude Mythos Preview. Prefilling, the practice of writing the start of the `Assistant` turn, is not supported on those models. Structured outputs is the Claude Platform feature for JSON that follows a schema, and it is an option only on models that support it. System prompt instructions are the other route to controlling the output format.